Fatima, on call for the platform team, rolled out new runner settings an hour ago. She wants a quick way to see whether a given machine picked up the gateway's address without digging through its configuration.

The startup log answers this. When a Claude Code self-hosted runner has the address of the self-hosted Agent Proxy (public beta), it logs this text at startup, followed by the address:

```
Every session on this runner goes through the agent proxy at
```

Fatima reads the runner's log, finds that line, and checks that the address after it is the expected `https://<proxy-host>:8443`. The address is set either with the `--agent-proxy-url` flag or with the `SELF_HOSTED_RUNNER_AGENT_PROXY_URL` environment variable, so those are the two places she looks at when the line is absent.